The launch-watcher agent, part of the Product Counsel Plugin in Anthropic's claude-for-legal repository, is meant to be run once a day. Each run pulls tickets from the launch tracker whose launch dates fall in the next 30 days. Starting the daily run is left to the user: the agent file notes that "Claude Code agents do not self-schedule" and suggests a morning reminder, which can be a calendar block, a cron job or a team ritual.